**Where does `internalAccountId` come from for a TRES Finance rollup rule, and can I query `platform` on a wallet?**

The value is the wallet's integer `id`. The tres-rollup-rules skill in the TRES Finance plugin for Claude Code lists wallets with this GraphQL query:

```graphql
query Wallets { internalAccount { totalCount results { id name identifier parentPlatform platforms balancesCount status } } }
```

Each result's `id` is what a rollup rule (a rule consolidating repetitive sub-transactions) uses as its `internalAccountId`. As for `platform`, wallets in TRES Finance have no singular field by that name. Use `platforms`, which is a list, and `parentPlatform`, which is a string; both appear in the query above.